**Fields of an example action instance (email-agent demo)**

An action instance, in the Actions Specification (v2) of the email-agent demo from `claude-agent-sdk-demos`, is the object the chat agent builds when it supplies parameters to an action template. The specification's conceptual TypeScript example carries eight fields: `instanceId`, `templateId`, `label`, `description`, a pre-filled `params` object, `style`, `sessionId` and `createdAt`.

```typescript
{
  instanceId: "act_abc123",
  templateId: "send_payment_reminder_acme",
  label: "Send payment reminder to ACME Corp for Invoice #2024-001",
  description: "Invoice #2024-001 ($5,000) is 15 days past due",
  params: {
    invoiceNumber: "INV-2024-001",
    amount: "$5,000",
    dueDate: "December 15, 2024",
    daysPastDue: 15
  },
  style: "primary",
  sessionId: "session_xyz",
  createdAt: "2025-01-06T10:30:00Z"
}
```